A team that wants only a different system prompt on its coding agent can send `system` by itself, and the stored name, model, tools and description survive untouched. Because the configuration now differs, a new version of the agent comes into being. The same request would be refused if the agent had been archived. These three behaviors (preserved omissions, versioning on change, and rejection for archived agents) belong to the agent update operation in Claude Managed Agents, which is in beta.